A Google Cloud project that already handles production traffic, or that would also serve end customers without Enterprise Frontier Safeguards (EFS), doesn't qualify for a platform's EFS setup. An Anthropic organization created through Google Cloud Marketplace doesn't qualify either: it must have been created as a company on the Claude Console. The person doing the work holds two roles, Owner of the project and Organization Admin of the Anthropic organization. These conditions apply to companies offering the EFS beta to their own customers on Claude models on Google Cloud (Google managed).